# How to clear two Claude Tag admin console errors

Claude Tag, Claude's Slack integration, is set up and administered at `claude.ai/admin-settings/claude-tag`. One error there is harmless, while the fix for the other deletes data.

## "Couldn't load Slack scopes. Reload the page to try again."

This banner can appear on the **Slack** page or on a workspace or channel page, all opened from the **Channels** tab under **Claude's access**. On the **Claude's access** tabs themselves, the same failure reads "Couldn't load Claude's access. Try again." with a **Retry** button. The request that fetches your scope list from Claude's backend failed. Slack permissions aren't the cause, and your configuration is intact.

1. Reload the page or select **Retry**. Usually the settings or list then render.
2. If the error survives reloads, look for an active incident at status.anthropic.com and try again in a few minutes.
3. With no incident posted and the error continuing, contact Anthropic support at support.claude.com and give the time it occurred.

## Pairing code rejected: already connected to a different organization

A pairing code, obtained by sending `@Claude connect` in Slack, links a workspace to a Claude organization. Each Slack workspace can pair with only one organization at a time, so the setup page rejects the code when the workspace is paired elsewhere.

1. Find the organization that holds the pairing. If your company has several Claude organizations, it is often a test or trial one.
2. Have an Owner in that organization disconnect the workspace under **Connected workspaces** on their **Slack** page.
3. Send `@Claude connect` again and redeem the fresh code in your organization.

**Warning:** step 2 deletes the workspace's Claude data, including its memory, channel configurations, sessions, and the routines set up in its channels. The deletion can't be undone.